**I have the `id` of a domain entry on a Claude Tag Bundle. How do I pull its history from the Activity Feed?**

Look for that `id` in `rule_id`. The feed calls a domain entry a "proxy rule", and three events carry the entry's `id` in that field: `ccr_agent_proxy_rule_created`, `ccr_agent_proxy_rule_updated`, and `ccr_agent_proxy_rule_deleted`.

Those event names are also recorded for Bundle credentials, so check the created event to see which kind you have. For a domain entry, `ccr_agent_proxy_rule_created` leaves `injected_credential_id` unset. For a credential, that field holds the credential's `id`. The history includes only changes made while the Compliance API was on. The Claude Tag API is in beta for Claude Enterprise organizations.